**Our shopping assistant has to cover a lot of different areas. Why not give each area its own subagent under one orchestrator?**

Anthropic's commerce agents guide (September 2, 2026) calls that design tempting but suboptimal in practice. Its reasoning is that a commerce conversation is one tightly coupled session across multiple intents and turns, and it needs considerable shared context.

In a subagent architecture, the orchestrator (the agent that delegates to the others) holds the cart or staged changes, the user's preferences, and the conversation history. Every handoff to a subagent is state-lossy, which often hurts the quality of the subagent's response and therefore the overall response. The guide adds that each handoff can cost several times the tokens and adds seconds of latency.